A developer of a report-writing tool caps Claude Fable 5 at 1,024 output tokens. When a blocked request moves to Claude Opus 4.8, she wants that second try to have more room and different settings, without touching the first.

Server-side fallback (beta header `server-side-fallback-2026-06-01`, on the Claude API and Claude Platform on AWS) allows per-attempt overrides. Each entry in the Messages API `fallbacks` array may set `max_tokens`, `thinking`, `output_config` and `speed` for that attempt only:

```json
{
  "model": "claude-fable-5",
  "max_tokens": 1024,
  "fallbacks": [
    { "model": "claude-opus-4-8", "max_tokens": 8192, "thinking": {"type": "disabled"}, "speed": "fast" }
  ],
  "messages": [
    { "role": "user", "content": "Hello, world" }
  ]
}
```

Two conditions apply. Overriding `output_config` or `speed` needs the same beta headers that those fields need at the top level. And once an entry's overrides are merged into the request, the result must be a correctly formatted direct request to that entry's model.